**How far back a Claude API cost report can begin**

Cost reports from the Claude API cannot begin before 2026-01-01T00:00:00Z. They also have a rolling limit: when the first page is requested, the start has to land on a UTC day at most 456 days before the current UTC day. The start moment itself is counted in the range, and it is written as an RFC 3339 timestamp that includes a timezone. On the beta Get Cost By Dimension endpoint, `GET /v1/organizations/analytics/cost`, this value goes in the mandatory `starting_at` parameter.